**When the credential helper stops refreshing before each turn in Claude Desktop on 3P**

If Claude Desktop on 3P runs its credential helper only when a session starts or after the inference provider rejects the token, a short cache time can be the cause. Normally the app tests the cached token's expiry ahead of every turn and re-runs the helper executable (`inferenceCredentialHelper`) in advance. A cache time of two minutes or under removes that test, leaving session start and provider rejection as the triggers, and the rejection trigger can itself be disabled with `inferenceCredentialHelperSilentRefreshEnabled`. The threshold is 120 seconds in `inferenceCredentialHelperTtlSec`.